**I wrote my own reviewer agent and called it `anthropic.advisor` so it would blend in. Will that clash with the built-in advisor?**

It will as soon as the built-in one is on. In Claude Managed Agents (beta), enabling the advisor, the model that the primary thread consults mid-turn, reserves the name `anthropic.advisor`. With an advisor enabled in the `multiagent` block, for example

```json
"advisor": {"type": "enabled", "model": "claude-opus-5-6"}
```

listing an agent that is literally named `anthropic.advisor` is rejected with a 400. The platform uses that name itself: every consultation runs in a thread called `anthropic.advisor`, and the name appears in the events for it. Rename your reviewer to something else before you enable the advisor.